**Q: I took "Platform Awareness" in the AI Fluency course to mean knowing all the impressive things AI tools are good at. Is that right?**

That is only half of it. Platform Awareness, as defined in Claude Academy's AI Fluency Framework Foundations course, is knowing what different AI systems can do, and it takes in their limitations as well as their capabilities. Someone who can list a system's strengths but not where it falls short has an incomplete picture. The definition also refers to different AI systems, so it is not confined to one tool. Platform Awareness is one of three components of Delegation, the competency of deciding how to share work between yourself and AI, alongside Problem Awareness and Task Delegation.